Yusuf set up an "are you sure?" check for model changes, and it works when he types `/model` in his terminal session. When he changes the Model setting in `/config`, no question appears and the switch is simply refused. He suspects a bug in his script.

The script is fine, and this is how Claude Code handles the decision. His check is a `PreModelSwitch` hook (v2.1.251 or later) returning `"permissionDecision": "ask"`. Only `/model` in an interactive session is able to show that confirmation prompt. Everywhere else, Claude Code treats `"ask"` as a refusal. That includes non-interactive mode with the `-p` flag, `/config`, and `set_model` requests from an Agent SDK host or Remote Control.

To confirm a switch, Yusuf should use `/model` interactively. For programmatic requests, his hook can look for `"source": "sdk"` in its input and return `"allow"` or `"deny"` deliberately.